Describing one element in words is awkward for Tanvi, who runs operations at a car-rental agency: "the second grey box under the map, not the first one." She would rather point at the box in her pickup-location prototype and say what's wrong.

Comments in Claude Design do that. To have Claude change one element, she:

1. Turns on comments.
2. Clicks the element.
3. Writes what she wants, such as "Show the opening hours above the address."
4. Keeps "Send to Claude" checked.

Claude makes the change and replies in the comment thread, and the change saves without a Save button. For something larger than one element, such as a new state of the page or another alternative layout, Tanvi asks in the conversation beside the canvas instead.